The advisor entry in Claude Managed Agents (beta header `managed-agents-2026-04-01`) names a more capable model that the agent's working model can consult mid-turn. It is an item of the form `{"type": "advisor", "model": ...}` in `multiagent.agents`, the agent's roster, where it sits alongside any specialist agents. The advisor is not written as a tool definition, and it is not created as a separate agent. In the Python SDK, the `multiagent` argument of `client.beta.agents.create` looks like this:

```python
multiagent={
    "type": "coordinator",
    "agents": [
        {"type": "advisor", "model": "claude-opus-5-5"},
    ],
}
```